Plugins in an organization marketplace that have no installation preference of their own take the marketplace's default, which is one of four values: `required`, `auto_install`, `available` or `not_available`. To learn which default a marketplace started with, find its `marketplace_created` record in the Claude Compliance API activity feed at `GET /v1/compliance/activities` and read `default_installation_preference`. A record without that field means the marketplace was created with no default preference set.